**The Tab key in a view-only doc in Claude Docs**

Tab, in a Claude Docs doc you can only view, moves between links in the text, mentions of a doc tab or another doc, any wide table, video play buttons, and the collapse or expand buttons beside headings if the doc has them. Wide tables are included so they can be scrolled with the arrow keys. Each heading button appears when focus reaches it, and Return (Enter on Windows) or Space on it collapses or expands that heading's section.